A CFO needs a variance analysis by noon. A brief has to be drawn from Salesforce and Slack, a board deck gets built, and Engineering has said an internal tool is out of reach for the quarter. These tasks are strung together as one business leader's uninterrupted morning, shown live so attendees can watch Claude handle what Anthropic presents as real work rather than a demo sandbox. The segment is called "Day in the Life," and it is part of the Virtual Claude Workshop.